A follow-up question on the same topic should not trigger a new Westlaw Deep Research session. A user who has had California non-compete agreements researched might, for instance, ask how Texas law differs on executive non-competes for the same period. When a question continues the topic, Claude is instructed to reuse the `conversation_id` that it saved from the first run. The CoCounsel Legal plugin's `cocounsel-legal:deep-research` skill gives the tool for this purpose as `follow_up_deep_research`.